Automatic retries in Claude Code do not apply to a failure that comes after Claude has finished its response. If a server error, a dropped connection or a stalled stream arrives at that stage, Claude Code makes no new request. It keeps the complete response and ends the turn normally.